**Q: I'm writing a Stop hook for Claude Code and want it to log which model ran and how big its context window is. Does the hook get told that?**

It does, starting with Claude Code 2.1.345 (December 10, 2026). That release added two values to what hooks receive: `model` and `context_window.context_window_size`. They were added for tool hooks, permission hooks and Stop hooks, so your Stop hook is covered. Read `model` from the hook's input for the model, and `context_window.context_window_size` for the size of the context window. A tool or permission hook can read the same two values if you later want that information logged there too.